A hobbyist runs GNOME on an old laptop and wants a small video-call window that looks as if it belongs on his desktop. A friend tells him to use the toolkit her company uses for its Windows and Mac builds. Which advice fits his project?

The Zoom plugin's guide to the Zoom Video SDK for Linux, in the anthropics/knowledge-work-plugins repository, offers a short rule for choosing between the two GUI frameworks, Qt and GTK. It recommends Qt for cross-platform apps, modern C++ features and better tooling. It recommends GTK for a native Linux look, a lightweight app and GNOME integration.

His three wishes match the GTK list exactly: native appearance, low weight and a fit with GNOME. His friend's preference matches the Qt list, because her team ships to several operating systems. By the guide's criteria, he picks GTK and she stays with Qt.